Owen does IT support at a design studio, and three colleagues ask him to undo custom palettes in the Claude Desktop app's Code tab. Each got the palette in a different way.

All three palettes come from Claude Code mods, plugins that set the app's colors, and how to turn one off depends on its origin:

- **Claude wrote it:** move its directory out of the mods folder of the session where Claude wrote it.
- **The person put it under `~/.claude/skills/`:** move its directory, such as `~/.claude/skills/paper/`, outside `~/.claude/skills/`.
- **The person installed it:** disable or uninstall its plugin from **Manage plugins** in the Desktop app. If **Manage plugins** isn't shown and the CLI is available, a marketplace plugin can be disabled or uninstalled from the shell.

Owen then starts a new local session in the Code tab on each machine.